A production scheduler was once misled by a report that showed a tally of mismatched records, with no hint of what they looked like or how old the exported data was. He wants pages that show both.

Two prohibitions in the Claude for Manufacturing plugin's house style, `shared/artifact-style.md`, cover his concern. First, skills must not skip the freshness banner on anything built from an export. The freshness banner is a panel placed before the numbers that states each source, when it last refreshed and the window it covers.

Second, the style says: "Do not render a count without an example row." A count tells someone that a problem exists, while an example row tells them what it is. The style's table rule asks for two or three real rows per finding, so the scheduler sees actual records beside each tally.